**Q: Am I right that Claude doesn't have to work from screenshots when it uses the Wonder plugin? A colleague told me it gets the real markup.**

Your colleague's description matches what Wonder says. According to Wonder's listing in the Claude marketplace, Wonder is built on real HTML and CSS, the languages that define a web page's structure and styling. The listing gives that as the reason Claude works with the actual design structure and styling on the Wonder canvas instead of screenshots. In its words: "Because Wonder is built on real HTML and CSS, Claude works with the actual design structure and styling instead of screenshots." This fits the plugin's basic premise, which is a canvas where every design is real code.